A platform team lead maintains an internal troubleshooting wiki. Some engineers run older Claude Code builds, and the errors they paste about dropped remote links don't match her entries.

The wording of Claude Code's Remote Control login messages changed between versions. Before v2.1.224, two messages read differently:

- `OAuth token refresh failed — run /login to re-authenticate` read `OAuth token refresh failed — re-authenticate, then re-enable Remote Control`.
- `JWT refresh failed: no OAuth token — run /login` read `no OAuth token available for recovery (code <N>)`.

Three more messages, `Claude.ai login expired`, `Claude.ai login was rejected`, and `OAuth token unavailable`, were added in v2.1.225, so builds before that version don't show them.

She lists each old wording beside its current equivalent, so an engineer who searches for `no OAuth token available for recovery` lands on the `JWT refresh failed` entry.